# Review notes on a Claude for Outlook rollout plan

An IT team drafted a plan for bringing the Claude for Outlook add-in to its Microsoft 365 organization. Four lines needed correction.

**Draft line 1: "Enable user access to the Office Store before deploying."**
Drop this step. The Office Store is now called Microsoft Marketplace, and Microsoft states that the setting governing user access to it does not apply to Outlook add-ins. Claude for Outlook can be deployed with the setting off.

**Draft line 2: "The on-call admin activates the needed role through PIM, then deploys from Integrated apps."**
This fails. PIM is Microsoft Entra Privileged Identity Management, and roles activated through it go unrecognized on the Integrated apps page of the Microsoft 365 Admin Center. It is a known Microsoft issue, tracking ID 11126536. Name an admin account that has the required role permanently active instead of PIM-eligible. Until one is available, individual users remain able to install the add-in on their own.

**Draft line 3: "Pilot users who self-install need no permission check."**
Add one. Installing for yourself requires the My Marketplace Apps user role in Exchange Online. Everyone has it under Microsoft's defaults, so verify that nobody in the organization removed it.

**Draft line 4: "If the add-in is still missing, keep waiting."**
Replace this with a deadline and a fallback. When 72 hours have passed since the store deployment and people still do not see Claude, deploy from the manifest file, which an administrator uploads directly in Integrated apps. A manifest deployment can itself take up to 72 hours to reach everyone, and people may need to restart Outlook.